Two user records can be returned from a Model Context Protocol (MCP) tool as a top-level array, without being nested under a key:

```json
"structuredContent": [
  { "id": "u1", "name": "Alice", "email": "alice@example.com" },
  { "id": "u2", "name": "Bob", "email": "bob@example.com" }
]
```

Alongside it, the same response has a `content` array containing a `{ "type": "text", "text": ... }` block. This shape is the response to the `list_users` tool shown in SEP-2106, a Final proposal created 2026-01-06. Clients that predate the SEP may reject the non-object value, which is why a server sending it MUST put the serialized JSON in a `TextContent` block as well.